**Q: Claude Desktop's security scan blocked a skill that one of our teams needs. Can I, as the admin, let that one through?**

In a third-party (3P) deployment you can, with `skillScanningAllowedFingerprints`, which Claude Desktop v20.24353.0 (2027-01-05) added. The setting holds the fingerprints of skills and plugins that the security scan blocked and that you choose to allow.

Ask the user to copy the fingerprint from the blocked item and send it to you. Read the files of that skill or plugin before you add its fingerprint to the setting. As with any new setting in that release, Linux devices had to be updated before it was deployed.